# Memo: which key scope each marketplace task needs

**To:** whoever provisions Enterprise Admin API keys for our Claude Enterprise organization
**About:** the plugin marketplace endpoints of the Plugins API

A plugin marketplace groups plugins, and our tooling touches marketplaces in three ways.

**Inventory tool: `read:plugins`.** It calls `GET /v1/organizations/plugin_marketplaces` to learn marketplace IDs, which we need for filtering the plugin list and for uploads. An ID is available even while a marketplace holds no plugin. Unfiltered, the list mixes organization marketplaces with members' personal ones, sorted by `created_at` descending. The filters are `owner_type` (`organization` or `user`) and `source`, and `limit` ranges from 1 to 1,000. The Python SDK fetches further pages as you iterate:

```python
import anthropic

client = anthropic.Anthropic()

for marketplace in client.organization.plugin_marketplaces.list(owner_type="organization"):
    print(f"{marketplace.id}: {marketplace.name}")
```

The same scope covers `GET /v1/organizations/plugin_marketplaces/{marketplace_id}`, which is `.retrieve(...)` in Python. If the library marketplace is missing, a broader scope will not help: it is listed only after something has first been created in it, through claude.ai or the API.

**Content checker: `read:plugins` or `write:plugins`.** The `validate_repository` and `validate_archive` endpoints, which preview a synchronization, are `POST` calls that nevertheless accept the read scope. A key limited to `read:org_audit` or `read:compliance_org_data` cannot use them.

**Default setter: `write:plugins`.** An installation setting controls who can use an organization-owned plugin, and `POST /v1/organizations/plugin_marketplaces/{marketplace_id}` sets the default for a whole organization-owned marketplace:

```python
client.organization.plugin_marketplaces.update(
    "marketplace_01Lp8uM5qS1yG6tV3aW4kQ7r",
    default_installation_preference="available",
)
```

That one field is required, and nothing else on the marketplace can be updated. Each plugin lacking its own organization-wide setting, whether present today or added later, then reports this value as its `organization_installation_preference`.